**Suggest patches** is the entry in the `/claude-security` menu that starts the fix flow of the Claude Security plugin for Claude Code. After picking it, you choose which findings from the scan report the plugin should address. A plain-language request starts the same flow, for example "fix finding F3", where `F3` is the ID that the report gave a finding. Turning findings into patches requires Git, and the job doesn't support other version control systems.